**Q: I'm new to the litigation-legal plugin. When I run `/matter-intake`, how does it decide how risky a matter is?**

The risk triage step measures the matter against your house calibration. In `/matter-intake` (litigation-legal plugin, anthropics/claude-for-legal), severity and likelihood are each rated high, medium or low by reference to the severity and likelihood bands in the plugin's config file, `~/.claude/plugins/config/claude-for-legal/litigation-legal/CLAUDE.md`. A matrix then combines the two into a risk rating, which has four possible values: high, medium, low or critical.

Two exposure items are captured alongside the rating. One is a damages exposure range, given as a best estimate. The other is non-monetary exposure, for which the skill prompts with injunction, consent decree, publicity and precedent.